**My admin says Claude Security is on. I've never opened it. How do I point it at my code, and how many repos can I add?**

Click the Security icon in the left sidebar of claude.ai, or go straight to `claude.ai/security`. Choose "New project" and name it; your role must be one that admins allow to create Projects. A Project is the unit of access control and billing in Claude Security. Each one takes up to eight repositories, from GitHub or from other Git providers. For every repository you add, you may optionally pick a branch, limit it to a folder scope, and list excluded folders. The feature is in beta for Claude Enterprise accounts.